An architecture firm has Windows machines in accounting and Macs in the studio. Oliver's token script lives at a different location on each, and he is looking for a way to list both locations in one setting.

No such list exists in Claude Desktop on 3P. Each plugin marketplace entry takes one `credentialHelper` path, which points to the executable that supplies the marketplace's token. How Oliver varies the path depends on how the configuration arrives. Where device management delivers it, he puts each operating system's path in that system's profile or registry policy. In the Enterprise Admin Console, he gives each group of users its own marketplace list with per-group permission policies.

On every machine, he installs the helper in a folder that only administrators can change, such as a folder under `C:\Program Files` on Windows.